**Q: I upgraded the Anthropic PHP SDK and now there are spans in my traces that I never instrumented. Where did they come from, and can I turn them off?**

They come from the SDK itself. Version 0.58.0 of the Anthropic PHP SDK (2026-10-14) added native support for OpenTelemetry tracing. If your app registers a global tracer provider, the SDK creates spans with it after the upgrade, and those spans are exported with the rest of your traces. Requests also get trace context headers from the global propagator.

There are two ways to disable this. Pass `openTelemetry: false` to the client, or set an environment variable:

```
ANTHROPIC_OPEN_TELEMETRY=false
```